**Building an offboarding script for departing staff. Is the Admin API's "sign out everywhere" call enough by itself?**

No, because that request was not a removal. The capability arrived in beta on November 5, 2026 for Claude Enterprise (claude.ai) organizations, and it let you sign a member out of Claude everywhere through the Admin API. The member stayed in the organization afterward and could sign in again, so it doesn't take someone out of the organization.

Two more points matter for your script. The request used a beta header, and there were some things that it didn't end. The "Sign a member out everywhere" guide gives the header and lists what the request leaves in place.